The conference demo is over, and Henrik, a developer advocate, no longer needs any of the cloud resources he set up for it. They were all defined in one folder of Terraform-compatible configuration, and he wants them gone.

The Turf plugin for Claude Code, an infrastructure-as-code tool built on OpenTofu, has a command for this:

```
/turf:destroy
```

It tears down all infrastructure that a configuration directory manages, using Turf. The scope is everything under that directory's management, which suits Henrik because his folder covers only the demo.

Two conditions apply. The command runs only when the user types `/turf:destroy`. And by default Claude asks the user before a destroy, though the user's AGENTS.md or CLAUDE.md file can change that default.